# Checklist: developing, forking and deploying the Slack × Claude Managed Agents bridge

These checks apply to teams adapting `managed-agents/slack` from Anthropic's claude-quickstarts repository.

**While developing**

- Build in a Slack Developer Program sandbox, as the quickstart advises, so a half-built bot never lands in production. The sandbox is a free Enterprise Grid org offering admin rights plus fake users and channels. It lives at Developer Program → Sandboxes and is separate from the "agent quickstart". You provision it empty or pre-loaded, become Primary Org Owner through the email invite, and create at least one workspace for the app.

**While changing the idle-webhook handler**

- Catch 404 and 403 on `sessions.retrieve`. Sessions made under other API keys in the same Anthropic workspace can't be read with yours.
- Preserve the order around `slack_route_sig`, the signature proving that the bridge created a session's reply route. Verification sits between the metadata read and the first Slack call, and the signature's deletion follows the delivery.
- Note the two local guards: an in-memory record of delivered sessions and a per-session lock taken right after verifying. They exist because the remote delete can fail and because two idle events for one session have different event ids.

**Before production**

- Use a dedicated Anthropic workspace, since discarding each unrelated session costs one `retrieve()` call.
- Compare your longest agent runs with the route's lifetime. An issued-at time is part of the signed text, and routes older than 24 hours are refused so that one with repeatedly failing delivery doesn't stay live without end. Raise `MAX_AGE_SECONDS` in `src/route-signature.ts` if runs last longer, or they lose their replies.
- Expect a rotation of `SLACK_SIGNING_SECRET` to invalidate signatures on running sessions, whose replies are then dropped with a log line.